Months ago, an organization administrator named Helen wrote maintenance scripts that manage her company's tunnels through the Admin API endpoints at `/v1/organizations/tunnels`. A colleague has shown her newer examples whose paths begin with `/v1/tunnels`, and she wonders which set to build on and whether her scripts are about to stop working.

The newer paths belong to the Tunnels API of the Claude API, which supersedes the Admin API endpoints at `/v1/organizations/tunnels`. Those older endpoints remain available during a migration window, so Helen has time to move her scripts over. For example, registering a CA certificate on a tunnel in the Tunnels API is `POST /v1/tunnels/{tunnel_id}/certificates`.

Two conditions come with the move. The Tunnels API is in research preview and may change without a deprecation period, and its requests must include `anthropic-beta: mcp-tunnels-2026-06-22`.